Suppose the Claude API returns a property in a shape other than the documented one, for instance something other than a string for `id`, and you have your own Java class for that shape. The Anthropic Java SDK can attempt the deserialization. Fetch the raw property as a `JsonField`, reach the unexpected value with `asUnknown()`, and hand your class to `convert`. With a custom type called `MyClass`, the steps chain together:

```java
Optional<MyClass> myObject = client.messages().create(params)
    ._id()
    .asUnknown()
    .map(value -> value.convert(MyClass.class));
```